A user profile identifies an end customer to Anthropic under Enterprise Frontier Safeguards (EFS) on Amazon Bedrock, and it shouldn't change. If a platform does need to change it, the limit is once in any 30-day period. The Bedrock project linked to the old profile can't move to another profile, so the platform repeats the onboarding steps for that end customer with a new profile and a new project.